Elena, a product manager, once experimented with a raw text-prediction model that rambled on instead of doing what she asked. Before approving an integration, she wants to know whether calling Claude through Anthropic's API will be the same experience.

The two are different stages. A pretrained model is trained on raw text to predict the next word, and the pretrained model underlying Claude is not inherently good at answering questions or following instructions. The final version of Claude available through the API went through further training, namely fine-tuning and RLHF (reinforcement learning from human feedback), to become more helpful and capable. Elena's team would be working with that final version rather than the pretrained one. This account comes from the evaluation questions of the Claude Cookbook guide "Retrieval augmented generation", published July 2, 2024, in the period of the Claude 3 and 3.5 models.